**Reducing misinterpretation and inconsistent format on complex tasks**

Less misinterpretation, steadier structure and format, and more accurate outputs are three gains available when prompting Claude on a complex task, and one technique delivers all of them: putting examples in the prompt. This advice dates from the period of the Claude 3 models and is found in the evaluation set of the Claude Cookbook's retrieval augmented generation (RAG) guide, published July 2, 2024.